Before approving a new Claude add-on for the design team, an operations manager asks which of the company's existing tools it can connect to and what each connection adds.

The README of Anthropic's Design plugin (anthropics/knowledge-work-plugins) lists five categories of MCP integrations, the connectors that link the plugin to other tools:

- Design tool (Figma): pull designs, inspect components and access design tokens.
- User feedback (Intercom, Productboard): raw feedback, feature requests and NPS data.
- Project tracker (Linear, Asana, Jira): link designs to tickets and track implementation.
- Knowledge base (Notion): brand guidelines, design principles and a research repository.
- Product analytics (Amplitude, Mixpanel): usage data for research synthesis and design decisions.

The named products are examples. For a tool that is missing here, the manager should check the plugin's CONNECTORS.md, which holds the full list of supported integrations.